Priya runs a protein chemistry lab and has watched colleagues use AI tools in scattered ways: one pastes in error messages, another drafts emails, and nobody has a method. She wants an organized way to learn how AI belongs in research, rather than a pile of tips from the hallway.

Claude Academy offers a course for this, AI Fluency for Scientists, which is currently in beta. It is a structured program that teaches how to approach scientific work in an AI-fluent way. Priya can find it at academy.claude.com/courses/ai-fluency-for-scientists. The course is aimed at working life scientists, needs no prior AI experience, and consists mostly of hands-on exercises in Claude, so she learns by trying things rather than only reading about them.